A developer can remove a long manual from every Claude API prompt, expose it through a tool, and find that the bill has not moved. Extra turns spent retrieving the deferred text can absorb the savings from the smaller prefix. Anthropic's cookbook workload showed this: the tool-wrapped manual cost the same as the setup using explicit prompt-cache breakpoints, and accuracy was lower. The technique, loading context on demand instead of inline, is called progressive disclosure, and an eval run measuring cost and quality per task is what decides whether to keep it.